**`dangerouslySetInnerHTML` and DOMPurify in the previews client**

`dangerouslySetInnerHTML` is the React mechanism that the AskUserQuestion HTML previews demo uses to display preview HTML. The demo is a TypeScript Claude Agent SDK sample in which options of the `AskUserQuestion` tool can include an HTML fragment in `opt.preview`. Its browser client, a React 18 app built with Vite, renders each such fragment as a card and sanitizes the HTML with DOMPurify. The rendering code is the `QuestionView` component in `client/App.tsx`. An option without a preview appears as a card with only its label and description.